A ski resort's concierge agent has the snow report's address written into its system prompt. After the self-hosted Claude Managed Agents deployment moved from 0.18.0 to 0.20.0, the agent stopped being able to open that page.

In 0.20.0, the `web_fetch` tool began fetching only URLs that come from certain sources and refusing the rest. A system prompt is not an accepted source. The fix is to have the application send the address in a user message, so the URL reaches the agent through the conversation.

The resort should also revisit its cost estimate. From 0.20.0, every `web_fetch` call makes one extra model request, and the deployment's inference provider bills for it, so an agent that fetches pages all day spends more than it did on 0.18.0.